**Q: I'm documenting the Crossbeam plugin for Claude for our sales ops folks, and I counted eight tools whose names begin with "get". Did I get that right?**

Yes, eight is correct. Of the 16 tools that the Crossbeam plugin lists in the Claude marketplace, half start with "get":

```
get_account_context
get_ecosystem_activity
get_list_context
get_partner_context
get_partner_opportunity_context
get_partner_overlaps_shared_context
get_partner_suggestions
get_partner_wishlist
```

Five of these end in `_context`, covering accounts, lists, partners, partner opportunities and partner overlaps by name. The other three are `get_ecosystem_activity`, `get_partner_suggestions` and `get_partner_wishlist`. For your documentation, the other half of Crossbeam's tool list is five "find" tools, two wishlist invite tools and one search tool.